On his first day with a new laptop, junior developer Arjun opens Claude Code in a github.com repository and finds `install gh for PR status` in the footer, where a teammate has a link to a pull request.

The text is a hint from Claude Code's PR status feature, which needs a GitHub token and found none. For github.com, and for a GitHub Enterprise host set as `GH_HOST`, the footer shows one of two hints when the token is missing: `install gh for PR status` if the `gh` CLI isn't installed, or `gh auth login for PR status` if it is. Arjun installs `gh` and runs `gh auth login`. Setting `GH_TOKEN` or `GITHUB_TOKEN` would also work for github.com.

On any other GitHub host, a missing token is silent: Claude Code shows no badge and no hint, and the fix is `gh auth login --hostname <host>`.